Midway through a chat, a bookkeeping assistant occasionally needs a rarely used function, such as one that reverses a payroll run. The developer expected a cache miss each time Claude picked up such a function and wanted to know whether that expectation was right.

With the Claude API's tool search tool, it is not. A tool marked with `defer_loading` is a deferred tool: it stays out of the system-prompt prefix. When Claude finds it through tool search, its definition loads as a `tool_reference` block appended inline to the conversation history. The prefix is left as it was, so prompt caching is preserved.

Compare that with editing the `tools` array by hand to add the payroll function on the turn it is needed. Modifying tool definitions invalidates the entire cache: tools, system and messages. Deferring the rare functions and letting tool search load them avoids that reset.